Sydney Levin, Head of Partnerships at micro1, spoke to the ethical side of the recruiting company's decision to build its AI interviewer on Claude. In Anthropic's case study, Levin said: "We really value Anthropic's commitment to ethical standards as a safety-minded research company." The remark illustrates one of micro1's stated reasons for selecting Claude, an ethical foundation aligned with micro1's values.